# Plan Review: A Draft RAG Feature Built on Claude

A developer submitted this outline for retrieval-augmented generation (RAG) over a company report:

```
1. Chunk the report
2. Embed each chunk
3. Store the embeddings in a vector database
4. Find the closest chunk
5. Send the chunk to Claude
```

**Comment on step 4: a step is missing before it.** The database compares embeddings, the number vectors that represent text, so the user's query has to be embedded first. The outline should also name the measure. Closeness is determined by cosine similarity, which is the cosine of the angle between two vectors, computed as cos(a) = (A · B) / (||A|| · ||B||) from their dot product and magnitudes.

**Comment on step 5: the question is absent.** The final prompt combines the user's question with the most relevant retrieved chunk. Having both is what allows Claude to give an informed answer grounded in the specific information in the knowledge base. A question such as "How many bugs did engineers fix this year?" would travel together with the software engineering chunk.

**Revised outline.** The complete pipeline has seven steps:

```
1. Chunk source documents
2. Generate embeddings for each chunk
3. Store embeddings in a vector database
4. Embed the user's query when a question arrives
5. Find the most similar stored embeddings by cosine similarity
6. Add the relevant chunks to a prompt with the user's question
7. Send the enhanced prompt to Claude for a response
```

**Comment on maintenance.** Whoever owns this feature should understand the flow and its math, including normalization (scaling vectors to magnitude 1.0) and cosine distance (1 minus cosine similarity). That knowledge helps in working with vector databases and in debugging when retrieval returns unexpected results.